**Worked example: auditing one team's setup for auto mode**

Suppose a team reviews its setup in January 2027. It is working from Anthropic's December 18, 2026 notice, which said that auto mode will require server-side safety checks, and that client-side checks will stop working, starting February 16, 2027. The team finds four items.

*An LLM proxy that edits responses.* All traffic goes through this intermediary, which sends requests to a Claude model but modifies the replies. The routing condition is met. The other condition is not, since Anthropic requires a gateway or proxy to pass both requests and responses through unchanged. The team turns off the editing.

*A nightly script and two services.* The script calls `claude -p`, so Claude Code on that machine gets updated. One service uses the Agent SDK for Python and has to run 0.2.192 or later. The other uses the Agent SDK for TypeScript, where the requirement is 0.3.345 or later.

*Two GitHub Actions workflows.* The first already uses `@v1` and needs no edit. The second is pinned to a release older than v1.0.298, so the team can move it to v1.0.298 or later, or switch it to `@v1`.

*A self-hosted runner.* Its configuration contains:

```
CLAUDE_CODE_AUTO_MODE_SERVER=0
```

One engineer points out that settings which turn off server-side checks will no longer apply in Claude Code 2.1.345 or later from February 16, 2027, and proposes leaving the line alone. Anthropic's instruction for self-hosted runners says such settings still have to be removed. The team updates the runner to Claude Code 2.1.345 and deletes the setting so that actions aren't blocked.